**Q: Train our own classifier or use Claude for moderation? I care about setup effort and what happens a year from now.**

Traditional ML is demanding at both points. Setting it up takes significant engineering resources, ML expertise and infrastructure spending. After it is established, changing it is laborious and data-intensive.

With Claude, a sophisticated content moderation system can be operational in significantly less time and at a much lower cost. Later, as your product or customer needs shift, Claude adapts to changed or added moderation policies without extensive relabeling of training data. Both a wish for fast, cost-effective implementation and an expectation that policies will evolve are indicators for choosing an LLM such as Claude over a traditional ML or rules-based approach.